**The Discover tab of `/plugin`**

The **Discover** tab, reached by running `/plugin` in a Claude Code session, lists the plugins from your marketplaces, which are the plugin catalogs added to Claude Code. Open it to see what Anthropic's official plugin marketplace offers. The other way to view that list is on the web, by browsing Claude Marketplace at claude.com/marketplace/plugins.